**Q: I've worked with paginated APIs for years, and my habit is never to treat a limited or top-10 result as a total. Does Anthropic's Small Business plugin take the same line?**

It does. The plugin's "Absent is not zero" file says a constrained or paginated call "describes its own slice, never the whole." Totals should come from something unconstrained, such as a balance-sheet line or a full count, or else be labelled as partial. A top-N summary must never be presented as a book total. The file's example is an aging report truncated to the top 10: the skill concluded that receivables were USD 25,907, while the real figure was USD 37,055, and the only 91-day debt was missing from the slice.